# How to Start a First nf-core/rnaseq Run with the Bio-Research Plugin

Anthropic's knowledge-work-plugins GitHub repository contains the Bio-Research plugin, whose nextflow-development skill carries a reference page for the nf-core/rnaseq pipeline. That page is pinned to version 3.22.2, so each command below passes `-r 3.22.2`.

**Step 1: Run the test profile.** The test command combines the `test` and `docker` profiles and writes its results to `test_rnaseq`:

```bash
nextflow run nf-core/rnaseq -r 3.22.2 -profile test,docker --outdir test_rnaseq
```

According to the skill's reference, this takes about 15 minutes and creates `multiqc/multiqc_report.html`.

**Step 2: Write a samplesheet.** A samplesheet is the CSV file that lists the samples and their read files. Its header is `sample,fastq_1,fastq_2,strandedness`:

```csv
sample,fastq_1,fastq_2,strandedness
CONTROL_REP1,/path/to/ctrl1_R1.fq.gz,/path/to/ctrl1_R2.fq.gz,auto
TREATMENT_REP1,/path/to/treat1_R1.fq.gz,/path/to/treat1_R2.fq.gz,auto
```

Three columns are required: `sample`, which takes alphanumeric names with underscores allowed; `fastq_1`, the absolute path to the R1 file; and `strandedness`. The `fastq_2` column holds the absolute path to R2 and is optional. Single-end data leaves it empty.

**Step 3: Launch the minimal run.** With the samplesheet saved as `samplesheet.csv`, the minimal command names the input, the output folder and the genome:

```bash
nextflow run nf-core/rnaseq -r 3.22.2 -profile docker \
    --input samplesheet.csv --outdir results --genome GRCh38
```

The profile here is `docker` alone, without `test`.

**Step 4: Handle upgrades deliberately.** When moving to a newer pipeline version, the reference advises checking the releases page at https://github.com/nf-core/rnaseq/releases for breaking changes and then updating the version number in the commands.